Three conditions decide whether a security finding gets a patch file or only a short explanatory note: the fix must address that single finding, add no new vulnerability, and otherwise keep the code behaving as before. Altering which inputs the code accepts is treated as altering its behaviour. If reviewers independent of the fix's author cannot vouch for every one of the three, no patch is written and the note says why. This is the bar set by the Claude Security plugin for Claude Code in its "Suggest patches" job.